# How to respond when `/teleport` or `/web-setup` is refused in Claude Code

Both commands need cloud sessions, and Claude Code may turn them down over your organization's cloud-session policy. These steps separate a policy that is off from one that couldn't be loaded.

**1. Look for a denial.** The line below means the organization's `allow_remote_sessions` policy is off, which removes cloud sessions and the commands built on them:

```text
Cloud sessions are disabled by your organization's policy. Contact your organization admin to enable them.
```

Carry on in a local session.

**2. Look for a loading problem.** Inside a session, a policy that couldn't be loaded is reported as:

```text
Couldn't verify your organization's policy for cloud sessions. Check your network connection, then restart Claude Code and try again.
```

In-session commands give this wording even in cases where the shell would print a `Cloud sessions aren't available:` message with a cause.

**3. Follow the in-session recovery.** Check the network connection, restart Claude Code, and submit the command again.

**4. Read shell output by its opening.** Starting, resuming, or messaging a cloud session from the shell, for instance with `claude --teleport`, can give other text. While the policy request is unfinished, the message is `Couldn't verify your organization's policy for cloud sessions. Check your network connection and try again.`, and a network check plus a retry is the fix. Once the request has failed for lack of a route to the API, v2.1.296 and later print:

```text
Cloud sessions aren't available: couldn't reach api.anthropic.com to load your organization's policy. Check your network or proxy.
```

Check the network or proxy, then run the command again.